A backend engineer has just finished a long Claude Code session in which several subagents read through her payment service. She rated the session and is now asked whether Anthropic can look at the transcript. She is inclined to help but wants to know what would actually be sent.

Selecting **Yes** on this follow-up uploads three things to Anthropic: the conversation transcript, any subagent transcripts, and the raw session log file from disk. Known API key and token patterns are redacted before upload. Source code, file contents, and other conversation content go as-is, so she should think about which files appeared in the session. Anthropic retains shared transcripts for up to 6 months. On Amazon Bedrock, Google Cloud's Agent Platform, Microsoft Foundry, and signed-in Claude apps gateway sessions, Yes saves the payload locally instead of uploading it.